A developer experience manager has seen colleagues use an AI coding tool only to explain confusing files, and he asks how far daily use can extend. Wiz's team began the same way, according to Anthropic's customer story: its first use of Claude Code was understanding unfamiliar code faster. Wiz's engineers also use Claude Code to review code, plan architecture and features, and run multiple instances simultaneously, each working on a separate feature in parallel. Some have moved away from traditional IDEs entirely. The team built custom MCP connectors for its monitoring systems, which enable Claude Code to help detect and debug issues in production and test environments. At the time of the story, it was also building an agent powered by Claude that monitors code in production, detects bugs and anomalies, and surfaces issues before they escalate.